**`webhooks.regenerate_signing_secret` (Anthropic Python SDK, beta)**

`client.beta.organization.webhooks.regenerate_signing_secret(webhook_endpoint_id)` regenerates the signing secret of an organization webhook endpoint. The endpoint's ID is the sole argument of this beta method in the Anthropic Python SDK. It calls POST /v1/organizations/webhooks/{webhook_endpoint_id}/regenerate_signing_secret and returns a `BetaOrganizationWebhookEndpointSigningSecret`. In the example, `client` is the SDK client and `webhook_endpoint_id` identifies the endpoint whose secret is regenerated.

```python
secret = client.beta.organization.webhooks.regenerate_signing_secret(
    webhook_endpoint_id
)
```